`anthropic-beta: ce-plugins-2026-09-01` is a beta header that changes how the Claude Enterprise Plugins API spells `content_scan.reason` values. With the header present, hyphens replace underscores, so `credential_exposure` arrives as `credential-exposure`. Some releases of the SDK and the `ant` CLI send the header automatically. Upgrading to a release that does not send it changes the values that come back.